A context, a region and a project ID are the inputs that Go code always gathers before calling Claude Models on Google Cloud (Google managed) through the Anthropic Go SDK. Whether credentials are passed as an argument decides the function. With only those three values, call `vertex.WithGoogleAuth(ctx, region, projectID)`. With a credentials value in hand as well, call `vertex.WithCredentials(ctx, region, projectID, creds)`. The package that holds them is `github.com/anthropics/anthropic-sdk-go/v2/vertex`.